# Worked example: following one MCP elicitation default from server to reply

This example traces a single pre-filled value through the Model Context Protocol (MCP). An elicitation is a request in which a tool asks for information on demand. The rules come from SEP-1034 (created 2025-07-22, status Final), which allowed string, number and enum fields to carry defaults. That proposal is a historical record, and the current MCP specification governs any later changes.

**Step 1: the server proposes a value.** An email reply tool looks up the participants of the original thread and builds a request in TypeScript:

```typescript
const response = await client.request("elicitation/create", {
  message: "Configure email reply",
  requestedSchema: {
    type: "object",
    properties: {
      cc: {
        type: "string",
        title: "CC",
        default: "john@company.com"
      },
      content: {
        type: "string",
        title: "Message",
        default: ""
      }
    }
  }
});
```

**Step 2: the client displays the form.** A client with default support SHOULD pre-populate the CC field with `john@company.com`. A client that doesn't understand defaults ignores the field, and it can add support whenever its developers choose.

**Step 3: the user reviews it.** The default is visible, so a user who wants someone else copied can replace the address before submission.

**Step 4: the client sends the data.** Full control over what reaches the server stays with the client, even though the server suggested the starting value.

Steps 3 and 4 supply two of the three reasons SEP-1034 gave for finding no new security concerns: user visibility and client control. The third is that the existing guidance against asking for sensitive information continues to apply to elicitation requests.